The **Submit for review** button on an app's page in the Claude Console begins publishing for Linked billing, part of the Claude Platform OAuth beta. Publishing is what takes an app from testing, where only named test users can link their organizations, toward being open to customers. Two conditions block it. The Console won't let you publish while any of the app's tabs holds unsaved changes, and you can't publish until client authentication is set up. Save your edits and finish client authentication first, then click the button.